The weekly inventory agent at a bicycle parts wholesaler appears to have run eleven times this month. Kwame, who administers it, suspects that colleagues started it by hand while testing, and he wants to count the timed runs separately. With Claude Managed Agents (beta), the endpoint `GET /v1/deployment_runs` lists deployment runs and accepts an optional `trigger_type` query parameter that filters by what started each one.

There are two values. `"schedule"` selects runs fired by the deployment's cron schedule. `"manual"` selects runs that someone started by creating a session directly against the deployment. When the parameter is omitted, all runs come back. Kwame requests the timed ones first:

```bash
curl "https://api.anthropic.com/v1/deployment_runs?trigger_type=schedule" \
    -H 'anthropic-version: 2026-10-21' \
    -H 'anthropic-beta: managed-agents-2026-04-01' \
    -H "Authorization: Bearer $ANTHROPIC_API_KEY"
```

A second request with `trigger_type=manual` shows the hand-started runs.